**Which beta header goes with Managed Agents webhooks?**

*I'm wiring up webhook notifications for my Claude agent sessions and I can't remember the beta flag. Is there a webhook-specific one?*

The required beta header is `managed-agents-2026-04-01`. It is the Claude Managed Agents header, and it is the only one listed as required for webhooks, so you have a single value to remember. Webhooks notify your endpoint of major state changes, for example `session.status_idled` when an agent is awaiting input. The feature is in beta on every model, on both the Claude API and Claude Platform on AWS. Copy the value exactly, including the date at the end:

```
managed-agents-2026-04-01
```